A consultant has been adding custom instruction sets to Claude for months, and one of them has grown very long. Lately the work feels slower and the answers seem worse. She wants to know what could be behind it.

Anthropic's "The Complete Guide to Building Skills for Claude" files the symptom "Skill seems slow or responses degraded" under large context issues. It names three causes:

- The skill content is too large.
- Too many skills are enabled simultaneously.
- All content is loaded instead of using progressive disclosure, which means that detail isn't held back in linked reference files.

The consultant checks her setup against each one: the length of her SKILL.md file, the number of skills she has switched on, and whether detailed docs sit inline. The guide's two solutions are to optimize SKILL.md size and to reduce enabled skills.